**Q: The script sits inside my Claude Code plugin, so `./scripts/analyze.js` is a fine way to reference it from a command, right?**

No. The command-development skill in the plugin-dev plugin (anthropics/claude-plugins-official) marks a relative path to a plugin script as wrong in its examples, and puts it first among four common mistakes to avoid. The correct form starts from `${CLAUDE_PLUGIN_ROOT}`, the environment variable for the plugin's root:

```markdown
# Wrong
!`node ./scripts/analyze.js`

# Correct
!`node ${CLAUDE_PLUGIN_ROOT}/scripts/analyze.js`
```

Both lines use the same bash-execution syntax, an exclamation mark followed by a command in backticks, and only the path differs. The skill's example `commands/analyze.md` notes that it uses `${CLAUDE_PLUGIN_ROOT}` for a portable path.